`/enterprise-search:digest`, a command of Anthropic's Enterprise Search plugin, takes either `--daily` or `--weekly`. The daily option reports what happened today across all sources, and the weekly option gives a rollup grouped by project or topic. A digest highlights action items, decisions and mentions of the user, and groups activity by topic so it can be skimmed.

```
/enterprise-search:digest --daily      # What happened today across all sources
/enterprise-search:digest --weekly     # Weekly rollup grouped by project/topic
```